The Zoom Cobrowse desk frame, served at `https://us01-zcb.zoom.us/sdkapi/zcb/frame-templates/desk`, is the agent's side of a co-browsing session, in which the agent views a customer's browser. The customer support co-browsing guide in the partner-built Zoom plugin (anthropics/knowledge-work-plugins) loads it inside an iframe on the agent portal, passing the agent's token in the `access_token` query parameter. That token comes from the app's `/cobrowse-token` endpoint.

```javascript
const iframe = document.getElementById("cobrowse-frame");
iframe.src = `https://us01-zcb.zoom.us/sdkapi/zcb/frame-templates/desk?access_token=${token}`;
```